**Q: I've been hunting through the Claude Tag BigQuery connector for the place where you pick datasets. We want to add a second one. Where's that option hidden?**

That option doesn't exist, because the Claude Tag BigQuery connector has no dataset setting. What Claude can read is scoped on the Google Cloud side, through the roles granted to the service account that Claude connects with. To add your second dataset, grant that service account BigQuery Data Viewer (`roles/bigquery.dataViewer`) on it in Google Cloud. Narrowing access works the same way: edit the dataset grants there. In both cases the connector in Claude Tag needs no change.